A new systems administrator at a publishing house is told, "We get Claude through Google, so set up the desktop app." Before touching any settings, he needs to know which arrangement the company really has, because Claude Desktop on 3P (the desktop app configured for third-party inference) has a separate deployment path for each of these:

- **Claude Models on Google Cloud (Anthropic managed)** is the Claude API, operated by Anthropic and billed through Google Cloud.
- **Google Cloud's Agent Platform (formerly Vertex AI)** is managed by Google.
- **The Claude API bought from Anthropic directly** is a third case.

He asks procurement who operates the service and who bills for it. The answer is that Anthropic operates it and Google Cloud bills it, so he follows the deployment for Claude Models on Google Cloud (Anthropic managed). Had the company used the service that Google manages, he would have deployed with Google Cloud's Agent Platform.